**Using `valid: true` as a release gate**

*We want to auto-approve marketplace changes whenever validation says `valid: true`. I figure validation is a full dry run of the sync, scan included. Safe assumption?*

It isn't a full dry run. The marketplace validation endpoints in the Claude Enterprise Plugins API (`validate_repository` and `validate_archive`) perform just the content checks that a synchronization begins with. They run no content scan. `valid: true` tells you that `marketplace.json` is well-formed and `plugin_errors` is empty, and nothing more.

A plugin with no errors in the report can therefore still fail, or be skipped, when the marketplace really synchronizes. Files that the scan cannot check are one such case: validation reports no error for them. Use the report to catch early problems, and confirm the outcome after the synchronization too.